A real estate agent who needs to locate someone in BoldTrail can search four ways through Claude: by name, by status, by tag or by owning agent. From there the agent can view the person's full profile and timeline, change their details or attach a note, and new contacts can be created as well. Removing a contact is not offered. These contact features belong to the BoldTrail plugin for Claude.